A fund operations manager has dozens of separate agreements with individual investors, and each quarter she has to work out who was promised what. The terms are scattered across many documents.

Anthropic's guide "The AI investment firm" describes Claude pulling them together. For side letters and limited partnership agreements (LPAs), Claude extracts the terms into an obligations matrix, a single layout of the obligations found in those documents. The guide names three things the team then uses the matrix for: most-favored-nation elections, fee checks, and investor reporting. Claude's role in this workflow is the extraction, and the team works from the matrix. The guide lists it under reviewing agreements and tracking investor obligations, next to Claude's playbook review of trading and deal agreements.